**Questions and answers for IT teams: custom roles and Owners on Claude Enterprise plans**

*Does someone have to be an Owner to get access to billing or privacy?*

No. On Claude Enterprise plans, an organization can now give a member access to billing or privacy through a custom role. Custom roles include admin permissions, which cover specific administrative areas, and a member can have them without being made an Owner.

*Which plans does this apply to?*

Anthropic describes the capability for custom roles on Enterprise plans. Its changelog entry, "Grant admin permissions without making someone an Owner," lists the product as Claude and the account type as Enterprise.

*Why did Anthropic put admin permissions into custom roles?*

According to Anthropic, there are two effects. Fewer people need the keys to everything, because a member can be given the administrative area in question without becoming an Owner. Work also doesn't have to wait on the few people who do hold those keys.

*Where are the permissions changed?*

Roles are edited in Organization settings > Roles. That is the place to go to change a custom role, and its admin permissions are edited there along with it.

*What does this look like in practice?*

Consider an organization in which one member needs access to billing and nothing calls for making that person an Owner. The organization can edit a custom role in Organization settings > Roles so that it includes the admin permission for billing. By Anthropic's reasoning, the member's billing work then need not wait on the few people who hold the keys to everything, and that group does not grow.